Claude Enterprise became Bristol Myers Squibb's chosen company-wide AI platform in May 2026. Anthropic's customer case study on the pharmaceutical company, known as BMS, lists three grounds for the choice: the platform's agentic capabilities, its security posture for regulated environments and its rapid pace of innovation. BMS had already been using Claude since 2023.